**Q: I always add "think step by step" to my Claude Code prompts to switch on deeper reasoning. That's still the trigger phrase, right?**

It isn't a trigger. In Claude Code, `think step by step` and `be thorough` are ordinary prompt text, read like any other words you type, and neither is a keyword.

The main control for how hard Claude thinks is the effort level, a setting you change separately from your prompt wording. Phrases like yours aren't entirely inert, because they can nudge Claude within whatever effort setting is active. They can't lift Claude past that setting, though. If a task needs more thinking than you're getting, change the effort level instead of stacking more of these phrases into the prompt.